Tomás runs product for a warehouse inventory tool, and his research is scattered. Two transcripts sit in his clipboard, a survey is in a spreadsheet, and the rest lives in various company systems. He asks whether it must all be merged into one file first.

No merging is needed with the synthesize-research skill in the product-management plugin of Anthropic's anthropics/knowledge-work-plugins repository, because it accepts any combination of inputs. Tomás can paste text (interview notes, transcripts, survey responses, feedback) and upload files. Four further inputs are available only if the tool is connected:

- A knowledge base, for research documents, interview notes and survey results.
- A user feedback tool, for support tickets, feature requests and bug reports.
- Product analytics, for usage data, funnel metrics and behavioral data.
- Meeting transcription, for interview recordings, meeting summaries and discussion notes.